**When I ask the LegalZoom plugin to get me an attorney, what happens behind that request? Do I get to see who is free and when?**

You do see availability. The LegalZoom plugin for Claude handles this through its attorney-assist skill, which does four things: it verifies your plan entitlements, matches you with the right legal specialty, compiles relevant documentation, and shows real-time attorney availability. The availability display includes named professionals and specific time slots. A LegalZoom Business Attorney Plan is required to use attorney-assist, and the skill connects you to the attorney with full conversation context.